Merely opening Claude Desktop is enough for a person to be counted in one figure on the **Analytics** page of the Claude government organization admin portal. That figure covers members with any usage and goes no higher than 10,000. It appears in the **Members with usage** tile, found on the beta **Breakdown** tab.